# Why SEP-1686 made MCP tasks a generic primitive

The Model Context Protocol proposal SEP-1686, created on 2025-10-20, introduced the task primitive: a way to call now and fetch the result later, using a task ID. The proposal survives as a historical record of the experimental tasks feature in the `2025-11-25` specification. Later protocol changes are not reflected in it, and the draft specification moves tasks into the `io.modelcontextprotocol/tasks` extension (SEP-2663).

Its authors could have tied tasks to tools or to particular methods. They chose a generic request augmentation mechanism instead, with the stated aim of maximizing protocol simplicity and flexibility. Tool calls can carry task metadata, and so can `resources/read`, `prompts/get`, `sampling/createMessage` and any request type added in the future.

One consequence is that the protocol needs only a single set of task management methods. `tasks/get` and `tasks/result` work uniformly across all request types, so implementers do not have to learn one asynchronous pattern for tools, another for resources and a third for prompts.

The design also avoids creating a separate execution model. A task is metadata that augments an existing request without replacing it. The original request and response flow stays intact, which means the request still gets its response eventually. What the task contributes is an additional, polling-based mechanism for retrieving the result.

Messages that arise along the way follow the same uniform rule. An elicitation sent during task execution, for example, is associated with its task through the `modelcontextprotocol.io/related-task` metadata key. That key applies whether the task began as a tool call, a resource read or any other request type.